**Q: The tau2-bench sweep in the "Picking the Right Model" workshop runs the whole airline benchmark, doesn't it?**

It doesn't. Sierra's tau2-bench airline benchmark has 50 tasks, but Anthropic's Code with Claude workshop uses only 20 of them for the sake of time. The 20-task subset is difficulty-stratified, with tasks ranked by Haiku baseline pass rate across 3 trials. The workshop's `eval-audit-and-sweep` skill includes a companion file, `references/tau2-bench.md`, that tells Claude Code which 20 airline task IDs belong to the subset when it sweeps across models and inference parameters.